**"Skill changed outside Terraform" warning**

"Skill changed outside Terraform" is a warning that the Anthropic Terraform provider shows in the next plan after someone publishes a version of a managed `anthropic_skill` without Terraform. The plan can't show what changed in the skill's files. Terraform proposes to publish the files declared in your configuration as a new version, and the next apply carries that out.